Monday.com is rated by the crm-autopilot skill, part of Anthropic's Small Business plugin, as the strongest of three homes for a lightweight CRM (the others are Google Sheets/Excel and Notion), on the condition that the owner already uses it. Board items act as records, per-column updates work, and both reading and writing are supported. The contact timeline already holds emails, calls, meetings and notes. For an owner who is in Monday.com daily, the skill says that maintaining their boards beats building a sheet they will forget to open.